"Version drift breakage" is the fourth and last entry in the Android troubleshooting guide of the Zoom plugin for Claude, a partner-built plugin in the GitHub repository anthropics/knowledge-work-plugins. For a Zoom Meeting SDK Android app broken by version drift, the guide recommends rebuilding against a pinned SDK version and revisiting renamed interfaces in the API reference map. After an upgrade, it also calls for re-testing the breakout, raw data and advanced feature modules.